The mandated bid format is, according to the `supplier-quote-request` skill in Anthropic's Claude for Manufacturing plugin, "the highest-leverage line in the whole package." It is the structure that every supplier is required to use when answering a request for quote. The skill argues that without it three suppliers reply in three shapes, and the buyer has to normalise all three by hand before comparing anything. At that point the comparison is partly the buyer's own reconstruction.